Priya runs a small scheduling startup for dance studios. Customers are arriving, yet she ends each week unable to say where her hours went, and she wants time back for decisions that only she can make.

Anthropic's Founder's Playbook for building an AI-native startup addresses this in its chapter on the Launch stage, when founders turn early traction into repeatable growth. It advises using Claude Cowork to run a structured audit of the founder's current operational load. The audit documents three things: every recurring task, every decision that lands on the founder's desk, and every workflow that only happens because the founder personally remembers to do it.

The playbook's reasoning is that building systems to free a founder's attention requires knowing exactly where that attention is going. For Priya, the inventory comes first, before any system is designed.